**Questions about prompts and consent in Claude Code 2.1.224 and 2.1.225**

*Why did `claude agents` start asking whether I trust a directory?*
Claude Code 2.1.225, released August 8, 2026, added a workspace trust prompt to `claude agents`. It appeared for untrusted directories and brought the command in line with `claude`.

*I logged in again and wasn't asked to approve my organization's managed settings. Is that expected?*
Yes, if those settings were the same as before. As of 2.1.224 (August 7, 2026), re-login and organization switching no longer brought the managed settings approval prompt back when the organization's settings were unchanged.

*What did the feedback survey's transcript share begin to include?*
Version 2.1.224 extended the share to the model settings of the last request. Those settings consisted of the system prompt, the tool definitions, and the model parameters.

*Does that upload cover my `CLAUDE.md` instructions?*
It does, because the system prompt includes them.

*Was the extra data sent without asking me?*
No. The upload happened with your consent.

*Did secret handling change?*
Secrets in the share were redacted as they had been before 2.1.224.

*What happened when the share was too large?*
The newly added fields were the first to be dropped: the system prompt, tool definitions, and model parameters.

*How do I know whether my installation has these behaviors?*
Run `claude --version` and compare the result with the version numbers above.